When Claude can both act on a task and reach the internet, it brings risks of its own. Text that Claude encounters while working may carry hidden instructions meant to hijack the task, an attack known as prompt injection. That pairing of agentic behavior and internet access is why Anthropic describes Cowork as having unique risks on Team and Enterprise plans. Owners who manage Cowork as an option separate from Chat should count prompt injection among them.